# Migration note: taking a compacting chat app from the Claude API to Amazon Bedrock

A chat application on the Claude API uses threshold compaction, the beta feature that replaces older context with an automatic summary. It opts in the way the Messages API requires: a `compact_20260112` edit in `context_management.edits`, sent with the `compact-2026-01-12` beta header. Before the move, its model has to be checked against the destination, because both Bedrock offerings list fewer models.

**Starting point.** The Claude API's Messages API supports Claude Fable 5.2, 5.1 and 5; Claude Mythos 5.2, 5.1, 5 and Mythos Preview; Claude Opus 5.6, 5.5, 5, 4.8, 4.7 and 4.6; Claude Sonnet 5.6, 5.5, 5 and 4.6; and Claude Haiku 5.5.

**Destination A: Amazon Bedrock.** The beta runs through the Messages API only. The supported models are Claude Fable 5.1 and 5, Claude Mythos 5.1 and 5, Claude Opus 5.5, 5, 4.8 and 4.7, Claude Sonnet 5.5 and 5, and Claude Haiku 5.5. Seven models drop out: Fable 5.2, Mythos 5.2, Mythos Preview, Opus 5.6, Opus 4.6, Sonnet 5.6 and Sonnet 4.6.

**Destination B: Amazon Bedrock (bedrock-runtime).** This beta is also Messages API only. It covers Claude Fable 5.2, 5.1 and 5, Claude Mythos 5.2 and 5.1, Claude Opus 5.6, 5.5, 5, 4.8, 4.7 and 4.6, Claude Sonnet 5.6, 5.5, 5 and 4.6, and Claude Haiku 5.5. Just two models are lost: Mythos 5 and Mythos Preview.

An app on Claude Sonnet 4.6 therefore keeps compaction on bedrock-runtime alone, while an app on Claude Mythos 5 keeps it on Amazon Bedrock alone.